The model you pick can change how long data must be retained on Claude Models on Google Cloud (Anthropic managed). With Claude Opus 5.6, retention of 30 days is required, except for organizations that qualify to use it under zero data retention (ZDR). The rule applies to all Covered Models, the group Claude Opus 5.6 belongs to, and it means a ZDR arrangement may leave some models out. It is one of the model-specific requirements in the Claude API's data retention policy, which this offering shares.